**If I give my Claude Managed Agents agent the agent toolset on Amazon Bedrock, it can search the web and fetch pages, can't it?**

It can't do so through that toolset. Amazon Bedrock does not support the `web_fetch` and `web_search` tools in the beta Claude Managed Agents API. As a result, the agent toolset `agent_toolset_20260401` holds only six tools on Amazon Bedrock: `bash`, `read`, `write`, `edit`, `glob` and `grep`.

Keep the two web tools out of the toolset's configuration as well. A request fails with a 400 error if a `configs` entry of an `agent_toolset_20260401` tool names `web_fetch` or `web_search`.